**Q: I assumed Harness Loop uses a single builder agent that works through the whole design from top to bottom. Is that how it runs?**

No, the work is split up. In the Harness Loop plugin by Thinh Le, the builder agent owns stage 3 (write), and each builder implements one slice of a settled technical design within one area of the codebase. Several builders run in parallel, one per area.

All of those builders work against the same contracts. Settling exact contracts is the job of the architect agent in stage 2, before implementation begins. Once implementation is done, the reviewer agent in stage 4 checks the change set for contract fidelity, among other things. The skill that corresponds to the builder's stage is harness-write.